**What should my Inference hooks server send back to allow or block a request?**

Send HTTP 200 with a JSON verdict in both cases. Inference hooks, available only to Claude Enterprise organizations, have Anthropic call your AI security server, an HTTPS service you run, for each governed request. The required `action` field carries the decision. This body lets inference, or a file, proceed:

```json
{
  "action": "allow"
}
```

And this one rejects it:

```json
{
  "action": "deny",
  "deny_reason": "This prompt appears to contain customer payment card data, which your organization's policy does not allow.",
  "reference_id": "scan_01HXPT4R9V"
}
```

The status code is identical for the two outcomes, so the JSON body alone tells Anthropic what you decided.